A keep-alive request on the Claude API is a call with `max_tokens: 0` that resends an unchanged prefix so the 5-minute prompt cache holding it stays warm. It goes out every 4 minutes, with the interval counted from the start of the previous request. In the test cells Anthropic ran on Claude Fable 5.1 on August 26, 2026, each keep-alive request that got an answer refreshed the cache, and its response showed no output tokens.

The setting in the request body is:

```json
"max_tokens": 0
```